**Q: My understanding is that when the initiating-coverage skill assembles the final report, Claude keeps the earlier company research pretty much as written instead of reworking it. Is that right?**

Yes. Step 5 of Task 5 (Report Assembly) in the initiating-coverage skill, from Anthropic's financial-services repository, says: "Use Task 1 research document almost verbatim. DO NOT rewrite." Task 1 is the company research stage, and its 6-8K-word document is treated by the skill as already professional, substantive analysis. Claude's job in this step is limited to three things: converting the markdown to DOCX formatting for Word, inserting relevant charts from Task 4 (the chart stage) inline throughout the text, and making minor style adjustments so the formatting matches the rest of the report.